A team can reach Claude through Microsoft Foundry, Claude Models on Google Cloud in either its Anthropic managed or Google managed form, Claude Platform on AWS, Amazon Bedrock, Amazon Bedrock (bedrock-runtime) or the Claude API directly. On each of these platforms, the Messages API lets Claude request shell commands that the team's application executes, and this holds for all models. The feature that provides it is the bash tool.